Token use is the reason to be selective about multi-piece orchestration in Claude Managed Agents (beta). All agents involved in a run spend tokens, so a task such as processing hundreds of documents can justify one while a small task does not. An agent whose job is simple should not have the feature on at all, and one that has it should keep runs to the tasks requiring them. The feature in question is dynamic workflows, governed by the `workflows` setting.